**The conversation name at the top of the screen in Claude**

In the Claude app, the name of an open conversation appears at the top of the screen and is clickable. A click on it reveals options for that conversation, including both "Delete" and "Rename". The name therefore serves as the shared starting point for two actions: removing the conversation and changing what it is called.